**Claude Desktop runs on my machine, and my machine can reach our internal MCP server just fine. So why does the custom connector keep timing out?**

The connection doesn't come from your machine. Claude's custom connectors reach their remote MCP server from Anthropic's cloud infrastructure, and that holds even in Cowork and Claude Desktop, which run locally on your computer. A server behind a corporate firewall, on a private network, or otherwise unreachable over the public internet fails to connect unless it uses an MCP tunnel.

There are two ways to resolve it. You can allowlist Anthropic's IP ranges in your firewall. On Enterprise plans, you can use an MCP tunnel instead.